Marcus has built three custom roles for his architecture firm's Claude Enterprise organization, one each for designers, project managers and accounting, and now needs to attach them to people. Groups are the link between roles and members.

He navigates to Organization settings > Groups and clicks "Add group" to create a group for each team or tier in his plan. He assigns each group to the custom roles he created, then adds members to the appropriate groups. Organizations using SCIM directory sync can sync groups from their identity provider instead, but under Invite only or JIT provisioning only manually created groups work for role-based permissions. Custom role capabilities take effect once a member's role is set to "Custom." Before that migration, Marcus confirms everyone is in at least one group assigned to a custom role, because members migrated without coverage lose access to all governed features.